**Decision guide: relying on Claude away from the terminal**

The Claude Code 2.1.345 notes (December 10, 2026) included three updates that affect work done in Slack or in cloud sessions on Claude Code on the web. Use them to settle common questions.

**Your team wants Claude in Slack but has been waiting for the beta to end.** Claude Tag in Slack was moved from beta to generally available on Team and Enterprise plans. If your organization is on either plan, the beta label no longer applies. The announcement named only those two plans.

**You want to know whether a scheduled task survives a hiccup at startup.** In Claude Code on the web, three kinds of scheduled task run were improved: one-time runs, runs started with Run now, and API-triggered runs. Most of those that hit a temporary problem while starting were retried instead of failing. The improvement covered most such runs, not all, and it covered problems during the start of a run. Keep an eye on results for tasks that matter.

**You keep setting the same `/autocompact` size in each cloud session.** The size you set with `/autocompact` began to be saved for most of your later cloud sessions on the same model. Two limits follow from that wording. A session on a different model is not covered, and some later sessions may still need the size set again. In a terminal or VS Code, this needs Claude Code v2.1.340 or later, which `claude --version` confirms.